A bakery chain's ordering agent has two opposite bugs. Some flour orders are never placed, and others are placed twice. The backend finds work only through webhooks and through the list of calls on each idle event.

Neither signal is dependable in a Claude Managed Agents (beta) session with async tools, where the agent keeps working while its tool calls run. The session stays `running` during other work, so an idle event or a webhook for a call might never come. That explains the missing orders. Several `session.status_idle` events can also list the same call, which explains the doubles.

The backend should act on each call's own event, such as `agent.custom_tool_use`. It finds those events by keeping a stream open, or by listing the events of `running` sessions too. It runs each call only once, however many idle events name it.